For months, the platform lead at a chain of veterinary clinics has tested plugin changes the hard way: connect the Git repository in claude.ai, see which plugins fail to arrive, delete the collection, and start over. Claude Enterprise's Plugins API offers a dry run that reports what a synchronization of that marketplace (the plugin collection) would do.

* `POST /v1/organizations/plugin_marketplaces/validate_repository` reads a public GitHub repository.
* `POST /v1/organizations/plugin_marketplaces/validate_archive` reads an uploaded `.zip` of the marketplace directory.

Nothing gets connected or stored by either call, so no cleanup follows, and the Activity Feed receives no entry for a validation. Both need an Enterprise Admin API key with `read:plugins` or `write:plugins`. The Plugins API serves Claude Enterprise organizations only; Claude Platform (Claude Console) organizations and organizations with HIPAA readiness enabled cannot use it.